**Legacy (disabled) channels in Claude Tag**

**Legacy (disabled)** marks a Slack channel that is still set to the earlier Claude in Slack, which is retired and was succeeded by Claude Tag. A mention in such a channel gets a notice or no reply. An admin moves the channel off Legacy by opening its page under **Claude's access > Channels**, going to the **Advanced** tab, and setting **Claude Tag version** to **New**.